**Sending a version, beta names or a workspace ID when archiving a thread**

A request that archives a Managed Agents session thread through the Claude API can carry a version string, a list of beta names and a workspace ID, each in its own header. The version, such as `2026-10-21`, goes in `anthropic-version`. Beta names, such as `managed-agents-2026-04-01`, go in `anthropic-beta`, whose type is an array. The workspace ID is a string sent as `anthropic-workspace-id`. None of the three is marked as required on the beta Archive Session Thread endpoint.